Claude Code is covered by an Anthropic zero data retention (ZDR) agreement in two situations: when it is accessed via the API with the customer's Commercial organization API key, and when it is used on an Enterprise plan. In both, the customer must have a ZDR agreement, which is subject to Anthropic's approval. Under that agreement Anthropic does not store inputs or outputs except where needed to comply with law or combat misuse or harm.